**Q: I've already cleaned up my tool names and descriptions. Is there anything else I can do so my Claude Agent SDK agent knows what sorts of tools are out there to look for?**

Yes: describe the tool categories in the system prompt. With tool search, the feature that defers tool definitions and loads them when the agent searches for them, a short system prompt passage listing the available categories gives the agent context about what it can search for. A single sentence such as "You can search for tools to interact with Slack, GitHub, and Jira." is the kind of text to add.

In TypeScript, pass it through the `systemPrompt` option of `query()`. In Python, the option is `system_prompt`. Choose the `claude_code` preset with `append` so that your text is added to the preset's prompt.